**Go/no-go checklist: sending production traffic to a new EFS workspace**

Work through this list before routing live requests to a workspace that should run on Enterprise Frontier Safeguards (EFS), which is in beta.

☐ **The platform is identified.** In EFS terminology, "Claude Platform" has a narrow meaning: the Claude API, set up in the Claude Console. Claude Platform on AWS and Claude Models on Google Cloud (Anthropic managed) are named separately, and their bucket requirements differ.

☐ **The required buckets are known.** Every EFS workspace needs a Safety data bucket, the bucket in your own cloud account that holds Sealed Safety Data (prompts, responses, and model reasoning encrypted in Anthropic's format). Claude Platform on AWS and Claude Models on Google Cloud (Anthropic managed) also require a Case bucket, where Anthropic sends Transcripts and Safety Cases that your team can read.

☐ **The bucket is connected.** It appears under **Storage destinations** on the Data retention page of the Claude Console. A bucket connected there is called a storage destination.

☐ **The bucket is selected for this workspace.** Connecting and selecting are separate steps. Choose the destination under **Sealed Safety Data storage** to make it the Safety data bucket. If the workspace also uses **Safety Case and Transcript storage**, choose the same bucket there, since a different one might not receive Transcripts and Safety Cases even when the save succeeds.

☐ **A new object has arrived in the bucket.** A new workspace, or one that had no bucket, usually starts using customer-owned storage within 10 minutes. It can take longer, so go by the object and not by the clock.

☐ **Ten more minutes have passed.** Count them from the arrival of that first new object.